**What is the `memo_task.md` file in the research-desk folder of Anthropic's cwc-workshops repo?**

It is the task prompt for the scheduled weekly memo of the Research Desk. The full path is `research-desk/prompts/memo_task.md` in the GitHub repository anthropics/cwc-workshops. The Research Desk is workshop sample code for Claude Managed Agents that builds an equity research desk reading SEC filings, and its README says the code is not maintained and not accepting contributions.

The prompt is a template with two placeholders, `{watchlist}` and `{edgar_identity}`. The first appears in the opening line:

```
You are running the desk's scheduled weekly memo. Watchlist: {watchlist}.
```

The second, `{edgar_identity}`, appears in step 1, where the agent sets up its EDGAR access.